**Keeping a multi-sentence FAQ entry together as a citable unit**

A help-center bot may want each citation to point at a complete question-and-answer pair, never at a lone sentence inside it. The Claude API allows this when the application supplies its own boundaries: each FAQ entry goes in its own text block, and the API adds no chunking of its own. That block becomes the smallest piece Claude is able to cite. The document type that behaves this way in the citations feature is called a custom content document.